Consider a Claude Platform organization with a default workspace and a second workspace for a deploy pipeline that uses Workload Identity Federation. The pipeline's service account, the non-human identity behind its federated tokens, belongs to the default workspace automatically, as every service account does. It does not belong to the second one until someone adds it, and until then its tokens cannot act there. The automatic link is called an implicit membership. The link that must be added for each non-default workspace is an explicit membership.